Adding one sentence seemed harmless: a developer at an aquarium supply shop sent a single new line of guidance for Claude's order tools in Slack, and the earlier guidance vanished.

The order tools are a Claude Tag Bundle, a named set of access with optional instructions, and an update replaces those instructions with whatever is sent. The request must contain the complete text wanted. In the Python SDK, the Bundle's `capp_` ID comes first, followed by the `instructions` keyword:

```python
client = anthropic.Anthropic()

bundle = client.beta.organization.claude_tag.bundles.update(
    "capp_011CZkZjLP1cWxj5EtMmdgbq",
    instructions="Check stock before you confirm an order. Quote tank sizes in liters.",
)

print(bundle.instructions)
```

Passing `instructions=""` clears them entirely. The text must follow the rules for Bundle instructions, and only sessions started afterward receive it. The Claude Tag API is in beta for Claude Enterprise organizations only, and changes need the `write:claude_tag` scope.